Fifteen models on the Claude API accept an advisory token budget for an agentic loop. By family, they are Fable (Claude Fable 5.2, 5.1 and 5), Mythos (Claude Mythos 5.2, 5.1, 5 and Claude Mythos Preview), Opus (Claude Opus 5.6, 5.5, 5, 4.8 and 4.7), Sonnet (Claude Sonnet 5.6 and 5.5) and Haiku (Claude Haiku 5.5). The feature these models share is task budgets, in beta and used through the Messages API.